"I wanted to reach out because I work with companies like yours" is how a new sales development rep begins nearly every draft, and her manager keeps sending them back. The Common Room plugin's compose-outreach skill addresses this in its formats guide. An outreach email should open by acknowledging the specific signal, that is, the observed activity behind the message, such as product usage or a community post. The guide says to start with "You", "Your team", "Saw that" or "Noticed", and not with "I". Its example email begins this way:

> Noticed your team has been deep in [feature] recently — you've hit [usage metric] in the last two weeks.

Following that pattern, the rep's first sentence describes what the recipient has done and leaves her own introduction out of the first word.